After adopting an open-source wrapper library to simplify model calls, an aquarium-care chat on Claude Fable 5.2 begins failing on later turns, though its conversation code is unchanged. That code is append-only: it returns assistant turns untouched, reuses one copy of `system` and `tools`, and adds updates at the end.

Those habits exempt an application from changes for the prefix check only when nothing rewrites its requests on the way. The check tests whether the content before each thinking block still matches what Claude saw, and it judges the request that arrives, not the one the code built. Any library, proxy, or gateway in between can introduce a change. The developer should compare what the wrapper sends with what the code passed in, looking for differences in `system`, `tools`, earlier messages, or thinking blocks that were left out or moved.